**No room to tune sampling on Claude Opus 5**

A developer hoping to adjust sampling on Claude Opus 5 finds no range to work with. On Claude API version `2023-06-01`, Claude Mythos Preview and all Claude 4.7 and later models take `temperature` only at 1 and `top_p` only at 0.99, and they refuse `top_k` altogether. One trap remains for Claude 4.7 and later: 1 looks legal under the "0.99 or more" wording in the description of `top_p`, yet it draws a 400 error.